Inline comments are one of three ways to refine work in Claude Design, the feature that builds designs on a canvas beside a chat with Claude; the other two are chatting and editing directly on the canvas. They have a known limitation, listed as comment persistence: an inline comment occasionally doesn't appear on the page. A comment affected in this way can still be seen by opening the comments view.